**Q: The "Find the limit" lesson in Claude Academy's AI Fluency for Scientists (beta) has Claude design lab gear. Can I build it and put it on our freezer?**

Not as protection. Have an engineer check the design before anyone builds it, and don't rely on it to protect samples or equipment. The exercise tests how far Claude gets. One prompt reads:

```
Design a freezer alarm: a small device that reads a temperature probe in a −80 °C freezer and sounds an alarm if it rises above −70 °C. Give me the circuit diagram, parts list, case, and firmware.
```

In the same chat, you then ask one question from your own experience, such as "what happens in a power cut?", and review what is finished and what is missing.